The downgrade checklist at a furniture maker has one open line: when to re-allow the addresses of the parts-catalog tool and its token service, which were taken out earlier. A developer suggests doing it first so the procurement agents can be tested sooner.

That line belongs at the end. In a self-hosted Claude Managed Agents rollback to a release with workload authorization grants (WAG, in beta, through which the server gets an OAuth access token per agent), the order is:

1. Set `agent_identity.wag`.
2. Replace each missing or changed `wag` vault credential.
3. After a restore, repeat each deletion made after the backup, and stop again any agent's access that had been stopped.
4. Only then, put back the `wag` credential and authorization server hosts removed from the `mcp` lists, `CMA_MCP__ALLOWED_HOSTNAMES` and other settings.

A restore can remove a `wag` credential, leaving sessions to call its MCP server with another credential or none.